Nadia added a custom program to her team's proxy to handle requests from Claude Code sessions. After her latest edit, developers report requests answered with 503, and the proxy's log shows `agent_proxy_hook_failed` lines.

Those lines mean the self-hosted Agent Proxy's request hook, the `request` file in its hooks folder, failed. Each line's `reason` field says how, with one of these values: `start`, `exit`, `response`, `timeout`, `busy`, `body`, `body_timeout`, `files`, or `canceled`. Nadia reads the `reason` on the failing lines first, so she knows which kind of failure she is looking for. Then she tests the hook by running it on a sample request, which lets her work on the program itself instead of guessing from the 503s.